"Building AI-native across industries with NTT, Mizuho and Mercari" was a Founder stage session on the Code w/ Claude 2026 Tokyo agenda, scheduled for 10:00–10:30 Japan Standard Time (JST). It listed three speakers, one from each company in the title: Carlos Donderis of Mercari, Takashi Ebihara of NTT Inc and Tatsuto Fujii of Mizuho Financial Group, Inc.